**Q: What are "learning components" doing in the math part of the differentiation skill? Required?**

They're optional, and they serve the teacher plan. In the math sequence of Anthropic's `k12-lesson-differentiation` skill, learning components are sub-skill descriptions for a standard, fetched from the Learning Commons Knowledge Graph:

```
find_learning_components_from_standard(caseIdentifierUUID)
```

Here `caseIdentifierUUID` is the identifier of the standard that was resolved earlier. The skill extracts up to 5 sub-skill descriptions and uses them to verify its rule R2, which says all components must appear across all tiers. The tiers are the below, at and above proficiency-level versions of the lesson.